**Can I bring sub-agent coordination or task management ideas to the MCP Apps group?**

Those go elsewhere, because general agent orchestration is out of scope for the MCP Apps Working Group. Within the Model Context Protocol community, agent loops and sub-agent coordination belong to the Agents IG, and task management belongs to the Tasks and Events WG. The MCP Apps Working Group maintains the official extension for interactive user interfaces over MCP, and it covers only the interactive UI surface and that surface's integration points. An idea about interactive UI within an agentic flow does fit, since the group coordinates with the Agents IG on that subject.